The report built cleanly, so the developer of a Claude-based meeting-minutes app assumed everything was in place. A colleague then opened it to learn what the new version did differently and found that area blank.

A clean build doesn't prove completeness. The claude-api skill's eval report builder raises no error when a non-baseline variant, a tested version such as `v1`, lacks the files describing its edits. It produces a report whose Harness Changes panel is quietly empty.

Three items should be checked in each `v<N>` directory. `change.md` gives the rationale, and its first non-heading line becomes the variant's description. `change.patch` is a unified diff of the edited harness files against real source paths. Snapshot pairs named `<name>.before.<ext>` and `<name>.<ext>`, one per edited file, enable the cumulative diff versus `baseline`.